The notes file for a Claude-based garden-planning assistant has grown a new entry with every experiment. Entry two declares a winner, entry five contradicts it, and a colleague quotes the wrong one in a meeting.

Claude's eval hill-climbing loop treats its summary file differently. After each round of changes is scored against the eval, `narrative.md` is overwritten wholesale. It is a snapshot of the story so far and is never kept as an append-only log, so an outdated verdict does not linger beside the current one. The layout stays the same on each rewrite: the current status table, with a row per round, sits at the top, and the summary paragraph naming the winning variant goes below it. Per-round detail remains in each round's `vN/change.md` and `vN/summary.json`, which are read again for every rewrite.